A novelist's drafting app builds Claude's reply from raw Claude API stream events in TypeScript. Since the developer added a live thinking counter, some saved blocks have gained a stray property with the value `"undefined"`.

The counter relies on the `thinking-token-count-2026-05-13` beta header, which adds `estimated_tokens` to `thinking_delta` events. Those events can also occur inside a `redacted_thinking` block, which the API can return when part of the reasoning is redacted for safety. Such a block arrives whole in `content_block_start`, holds encrypted data, and has no text field to append to. The handler should count the estimate and then check the block type:

```typescript
if (delta.type === "thinking_delta") {
  total += delta.estimated_tokens ?? 0;
  if (block.type === "thinking") block.thinking += delta.thinking;
}
```

The redacted block stays unchanged and is sent back like any thinking block.